Before giving Claude access to an MCP or website beyond its default settings, weigh carefully how far you trust it. The decision is yours: you choose the MCPs to connect, how frequently they prompt you, and what internet access Claude has. A tool marked "Needs approval" does not always prompt, because Auto mode can run it without asking unless the automated check flags the action as risky. These controls make up Claude Cowork's permissions, which match those used for chat.